**Which agent runs in which `/feature-dev` phase?**

Exploring a codebase, designing an architecture and reviewing finished code are each handled by a dedicated agent during a `/feature-dev` run. Exploration happens in Phase 2 and falls to `code-explorer`. Design takes place in Phase 4 and goes to `code-architect`. Review comes in Phase 6 and uses `code-reviewer`. The workflow launches them automatically at those points, and a user may also call any of them by hand. These three agents come with Anthropic's Feature Development Plugin.